A concert-ticketing company already uses Claude through AWS, and an engineer is filling in a design note for agent notifications: where the feature runs, how mature it is, and what happens to old conversations.

Claude Managed Agents webhooks are available on the Claude API and on Claude Platform on AWS, with beta status on both. The beta header is `managed-agents-2026-04-01`.

For the storage line of the note, sessions are stateful resources, and their transcripts persist until you delete them. The feature is not eligible for zero data retention (ZDR), with one exception: self-hosted Managed Agents under Legacy ZDR. If the company wants to clear out old sessions, it deletes them itself. A permanent deletion fires the `session.deleted` webhook, which is final because no session is left to fetch.